Tomás, a freelance operations consultant, has a list of tasks that a client wants done in their customer system, and he cannot tell which of them the current link to that system can handle. The client uses the AI CRM by MakeBox plugin from the Claude marketplace, which includes makebox-crm-api. This component has two duties. It chooses a tool that is available in the current MakeBox CRM connection, and it explains operations that are unsupported. The choice is tied to the connection in use, so only tools present in that connection are candidates. Going down his list, Tomás can look to makebox-crm-api for a tool where the connection offers one and for an explanation where an operation is not supported.